A 400 error on a Claude API request with a schema in `output_config.format` can come from a JSON Schema feature that isn't supported. Cleaning up a raw schema ahead of time involves two removals: the unsupported features, and any keywords from outside JSON Schema, such as the `nullable` keyword that an OpenAPI spec may contain. Both steps prepare a schema for structured outputs.